Subscribers, total views and recently published videos are the points on which Claude can compare public YouTube channels, competitors for example, using the Windsor.ai for YouTube & Video plugin. The channels compared are the public ones that the user follows in Windsor.ai. This comparison comes from the following command:

```
/competitor-channels
```